**Q: I own our organization's Claude Team account. How do I add Wiley's research connector for the team?**

The connector is called Scholar Gateway, and it gives Claude authenticated access to snippets of peer-reviewed research papers from Wiley. On Claude Team and Enterprise plans, an organization owner adds it in four steps:

1. Navigate to Admin settings > Connectors.
2. Click "Browse connectors".
3. Click "Scholar Gateway".
4. Click "Add to your team".

Scholar Gateway is in Beta and requires a Wiley subscription. Existing Wiley journal subscribers need to upgrade after a trial period to allow AI access, and new subscribers need to subscribe, subject to a trial period.